**Q: Which tools does the Supabase connector give Claude for handling whole projects and organizations? Anything about cost?**

The Supabase connector in the Claude marketplace lists two organization tools, six project tools, and two cost tools.

For organizations, the tools are `list_organizations` and `get_organization`.

For projects, they are `list_projects`, `get_project`, `create_project`, `pause_project`, `restore_project`, and `get_project_url`. Between them, these cover finding a project, creating one, pausing and restoring it, and retrieving its URL.

Cost has its own pair: `get_cost` and `confirm_cost`. A request such as "list my Supabase projects" corresponds to `list_projects`, and "pause this project" corresponds to `pause_project`.